**Tracking Claude adoption across a whole Enterprise org**

*We rolled out Claude Enterprise company-wide. Some people chat, some work in projects, and the engineers use Claude Code. I'd love to pull adoption numbers for all of that into our BI tool. Is there an API that looks across products?*

Yes, the Claude Enterprise Analytics API is built for that. It serves Claude Enterprise organizations and reports engagement, adoption, and cost data for the organization as a whole, spanning chat, projects, Claude Code, and other Claude products.

Requests authenticate with an Analytics API key, which is created in claude.ai and not in the Claude Console. The similarly named Claude Code Analytics API is a separate API: it reports daily Claude Code metrics for organizations on the Claude Platform and uses a Console Admin API key.